**No core switch for turning off simultaneous tool calls**

A developer who wants to stop a model from returning multiple tool requests together will find no such control in the core specification of Model Context Protocol (MCP) sampling. Some providers can disable parallel calls, and an implementation wrapping one of them MAY offer that ability, but only as an extension. By itself, the protocol allows parallel tool use through an array of `ToolUseContent`. MCP version 2026-07-28 deprecated sampling (LLM generation that a server requests through the client), so new systems SHOULD NOT depend on it and existing ones SHOULD call provider APIs directly.